A production planner is asked to help verify that the plant's systems agree on the time, and he needs one occurrence that two of them both logged. What should he look for? The `time-config.md` file in the Claude for Manufacturing plugin suggests three candidates for its offset self-check, the onboarding step that tests declared timezones against real data. One is a production work order with a completion timestamp in both the ERP and the MES export. Another is a downtime event that appears in both the maintenance record and the historian window. The third is a shipment found in both the ERP and the planning export. With one such event, both timestamps are converted into a single zone and compared.